Saving context space and usage on a task that doesn't call for Claude's enhanced reasoning takes a different step depending on the model. With Claude Opus 5.5, Sonnet 5.5 or another model where thinking is always on, the step is to select a lower effort level, because higher effort uses more tokens. With a model that lets thinking be switched off, the control to use is the thinking toggle.